**Q: The vendor CLI my agent runs needs an API token, and there's no MCP server for it. We're on Claude Managed Agents and may move to a self-hosted sandbox later. Same approach for both?**

Plan for two approaches. The first choice for a non-MCP API or CLI that needs a secret is a vault credential of type `environment_variable`. Vaults are the Managed Agents (beta) credential storage, and this credential type is substituted at egress, as the request goes out.

That mechanism doesn't fit every setup, and self-hosted sandboxes, where tools execute in your own infrastructure, are an example. In that case, expose the call as a custom tool. The secret stays host-side, with the code that handles the tool call.